A Claude Tag on-call channel-name prefix, such as `incident-`, can reach Slack channels that already exist as well as new ones. When an Owner adds the prefix at `claude.ai/oncall`, Claude also joins up to 20 matching public channels that are already there. The conditions are specific: the person adding the prefix is an Owner, the channels are public, and the count stops at 20. On-call is available on the Team and Enterprise plans.